Amara runs the build pipeline at a language-learning startup. A script there measures how long lesson prompts are before they go to Claude, and someone pasted the Google Cloud project ID straight into it. Each time the team switches projects, a person edits the file by hand.

The script calls Claude's Token Count API (beta reference), which returns a Message's token count without creating the Message. On Google Cloud (Google managed), the project ID is part of the URL, and the documented curl request fills it in from the `ANTHROPIC_VERTEX_PROJECT_ID` environment variable. The location segment in that request is `global`:

```
https://aiplatform.googleapis.com/v1/projects/$ANTHROPIC_VERTEX_PROJECT_ID/locations/global/publishers/anthropic/models/count-tokens:rawPredict
```

Amara replaces the pasted ID with `$ANTHROPIC_VERTEX_PROJECT_ID`, leaves `locations/global` as written, and sets the variable separately in each pipeline environment.